Untrusted workload isolation in self-hosted Claude Managed Agents sandboxes (beta) builds on key scope: an environment service key covers the work queue of one environment. When your sandbox runs untrusted code, consider provisioning a separate workspace and environment per trust boundary. Each key then reaches the sessions of a single boundary, such as one user's, not all sessions in a shared environment. On Claude Models on Google Cloud (Anthropic managed), separate workspaces don't limit the worker, whose IAM role applies to every workspace in the project, so use a separate project for each untrusted workload.